Ritu runs operations for a small online stationery shop, and before she adds any tool to her team's setup she wants to know who built it. A colleague has sent her a link to a decision-making plugin, and her first question is whether anyone has checked the identity of its author.

The plugin is "What If the Odds-Maker Built This", listed in the Claude marketplace on claude.com. The listing gives its maker as Lex from SigmaStudioz and shows its developer tier as Verified. The marketplace explains that label this way: "Verified plugins come from developers whose identity Anthropic has verified." The check described is therefore a check on who the developer is.

Both details appear on the listing page, alongside an "Add to Claude" link that opens in a new tab.